Withdrawn is the status of a Model Context Protocol (MCP) Specification Enhancement Proposal (SEP) that its own author has withdrawn. SEPs are the primary mechanism for proposing major changes to MCP, and Withdrawn is one of their eight statuses. It should not be confused with Rejected: a Withdrawn SEP was pulled by the author, whereas a Rejected SEP was turned down by the Core Maintainers.